**Choosing a profile ID by who pays for a Claude API request**

Decide who covers the cost first, and the profile ID follows. This applies to apps that use Linked billing (beta on Claude Platform), keep a user profile for each person, and have linked a separate profile to the customer's Claude organization.

| Who pays | Profile ID to send |
| --- | --- |
| The customer | The linked profile of the customer's organization |
| You | The individual's own profile can still be used |

One person's traffic can therefore go out under two different IDs, depending on the bill. In the Python SDK, the chosen ID goes in `user_profile_id`.